# How to generate a first synthetic test case for a prompt template

The Claude Cookbook recipe "Generate synthetic test data for your prompt template" is a Python notebook. It calls the Claude API through the `anthropic` SDK, with `MODEL_NAME = "claude-sonnet-5-5"`, and has Claude invent realistic inputs for a prompt. These steps produce the first test case.

**1. Write the template.** Supply your prompt as a string and put double curly brackets around each variable, meaning each placeholder to be filled later. The recipe's own example is a support bot for Acme Corporation that receives an FAQ and a customer query and must answer from the policies:

```python
prompt_template = """You are a customer support bot for Acme Corporation.
Here is an FAQ with Acme's relevant policies:
<documents>
{{DOCUMENTS}}
</documents>
Please respond to this customer support question using details from the policies:
<question>
{{QUESTION}}
</question>"""
```

**2. Identify the variables.** The notebook's helper finds the bracketed names:

```python
variables = extract_variables(prompt_template)
```

For this template it reports `DOCUMENTS` and `QUESTION`.

**3. Add golden examples only if you have them.** They are optional. `USER_EXAMPLES` begins as an empty list, and each entry you add is a dictionary from variable name to example value. The notebook includes code that collects such values with `input()`, but that code is commented out by default, so uncomment it if you want to be prompted.

**4. Request the test case.** The helper `get_test_data` builds a generation prompt, sends it to Claude and returns the reply text:

```python
planning_text = None
USER_EXAMPLES = []
result = get_test_data(prompt_template, USER_EXAMPLES, planning_text)
```

With no plan and no examples passed in, Claude is asked to write its own plan and to make up a complete value for every variable.